**Questions and answers: low-level control in the Anthropic TypeScript SDK**

*Can I call a path that has no typed method?*
Yes. The client of `@anthropic-ai/sdk` exposes HTTP verbs such as `client.get` and `client.post`, as in `await client.post("/some/path", { body: { some_prop: "foo" }, query: { some_query_arg: "bar" } })`. Client settings, including retries, continue to apply.

*How do I attach a query parameter to a call that would otherwise drop it?*
Use the request options, the object in the last argument position. For a message batch lookup this reads `client.messages.batches.retrieve(id, {}, { query: { baz: "value" } })`. A `body` option is available in the same place, and `headers` adds request headers.

*Are `query` and `body` merged with what the method already sends?*
No. Setting `query` displaces the method's own query parameters, so list them again if you need them. Setting `body` substitutes the full payload, and on `client.messages.create()` that removes `model` and `messages`.

*The API returned a field that the TypeScript type lacks. Is it gone?*
It is still on the object, because the SDK leaves extra response properties in place and doesn't validate them. Cast the response to the type you need, or use `// @ts-expect-error` where you read the field.

*Can the SDK use my own `fetch`?*
It can. By default a global `fetch` must be defined. To substitute another function, assign it with `globalThis.fetch = fetch`, or construct the client with `new Anthropic({ fetch })`.